To try her container launcher by hand, an engineer at a restaurant-menu design service needs to know where each of its inputs normally comes from.

A spawn script for self-hosted Claude Managed Agents (beta) draws on three sources:

- **The poller.** `ant beta:worker poll --on-work` sets `ANTHROPIC_SESSION_ID`, `ANTHROPIC_WORK_ID`, `ANTHROPIC_ENVIRONMENT_ID`, and `ANTHROPIC_ENVIRONMENT_KEY`.
- **The poller's host.** `ANTHROPIC_BASE_URL` reaches the script only when it has been set there.
- **Standard input.** The claimed work item arrives as JSON, and the script pulls the session's secret out of it:

```bash
ANTHROPIC_WORK_SECRET="$(jq -r '.secret // empty')"
export ANTHROPIC_WORK_SECRET
```

The secret belongs only in the sandbox that serves that session and should never be logged. The environment key stays out of the sandbox, since it gives access to every session in the environment.